Ingrid manages rental properties and has a tenant application form whose fields she wants pulled out into a list. She has already installed Anthropic's document plugin in Claude Code and is now hunting for a special command to switch it on.

She does not need one. After a plugin from the anthropics/skills marketplace is installed in Claude Code, a skill is used just by mentioning it. A skill is a folder of instructions, scripts and resources that Claude loads dynamically. Ingrid's plugin is `document-skills`, which can be installed with:

```
/plugin install document-skills@anthropic-agent-skills
```

The repository's README gives an example request that fits her task: "Use the PDF skill to extract the form fields from `path/to/some-file.pdf`". Ingrid types that sentence into Claude Code, replacing the placeholder path with the location of her application form.